For bid instructions and process correspondence, the Investment Banking plugin in Anthropic's GitHub repository anthropics/financial-services offers this command:

```
/process-letter [deal]
```

Alongside the command is a skill that triggers on particular wording. A request mentioning "final round letter", "management meeting invite", "bid procedures", "bid instructions", "process letter" or "IOI letter" (IOI meaning indication of interest) matches the triggers of that skill, which is called process-letter.